An administrator in a Claude Enterprise organization who wants to see how every RBAC Role treats one particular Connector can get that view from one endpoint. The request takes the Connector's `mcpsrv_`-prefixed ID in the path as `connector_id` and goes to `GET /v1/organizations/connectors/{connector_id}/rbac_roles`. This is the List Connector RBAC Roles endpoint, part of the beta Claude Connectors API.